`message_start` is the first event of a streamed Claude Messages API response. It holds a message object whose `id`, `type`, `role` and `model` are already set, while `content` is an empty array and both `stop_reason` and `stop_sequence` are `null`. A shortened example from `claude-opus-5-6` looks like this:

```sse
event: message_start
data: {"type": "message_start", "message": {"id": "msg_01...", "type": "message", "role": "assistant", "content": [], "model": "claude-opus-5-6", "stop_reason": null, "stop_sequence": null}}
```

Content blocks stream in the events that follow.